**Q: I've built agents before, so I assume I have to write a real `print_summary` function and run it to get my JSON from Claude. Where's that part?**

There isn't one. In the April 2024 Claude Cookbook recipe on JSON extraction with tool use, no function implementing the tool is ever run. The arguments Claude writes for the tool call are the result you want. The Python code loops over `response.content`, finds the block whose type is `tool_use` and whose name matches the tool, and takes its `input`:

```python
json_summary = None
for content in response.content:
    if content.type == "tool_use" and content.name == "print_summary":
        json_summary = content.input
        break
```

`response` is the value returned by `client.messages.create`. After the loop, `json_summary` holds the structured data, and the recipe simply prints it.